**Questions and answers: schemas in the Claude Messages API**

*Where does a JSON schema go in a request?*

That depends on what it describes. For a client tool (a function your code runs), the schema is the `input_schema` field of a definition in the top-level `tools` parameter, next to `name` and `description`. It defines the parameters the tool expects. For the response itself, use structured outputs and send the schema in `output_config.format` with the type `json_schema`.

*What does a structured outputs setting look like?*

This one asks for an object with a required `city` string and no extra properties:

```json
{
  "output_config": {
    "format": {
      "type": "json_schema",
      "schema": {
        "type": "object",
        "properties": { "city": { "type": "string" } },
        "required": ["city"],
        "additionalProperties": false
      }
    }
  }
}
```

*Which part of the response holds that JSON?*

The final `text` block holds it, provided that `stop_reason` is `end_turn`. Under a different stop reason, the JSON might be absent or only partly written, so test the stop reason before parsing.

*How can tool inputs be held to their schema?*

Turn on strict tool use by adding `"strict": true` to the tool definition. Every completed call then matches `input_schema`.

*Can a complex tool schema come with samples?*

Yes. Add `input_examples`, an array of example input objects that each validate against the tool's `input_schema`. It is worth considering when a tool has nested objects, optional parameters or format-sensitive inputs.